**What does the creative skill in the Quora Ads Optimizer plugin do? I write our ad copy, and a colleague handles the visuals.**

Both sides of that work fall under `quora-ads-creative-brief`, a skill in the Quora Ads Optimizer - Automations.app plugin in the Claude marketplace. It drafts new Quora Ads concepts and also reviews concepts, in three formats: text, image and video. According to Automations.app, two things guide the drafting and the review. One is question intent, and the other is verified landing-page claims. You could use it on written concepts while your colleague uses it on image and video concepts.